**Aren't 500s always safe to retry?**

*I've built plenty of API clients, and my rule is that any 500 gets retried. Does that hold for the Claude Compliance API?*

Not as a blanket rule. For a 500 Internal Server Error, the Compliance API's answer depends on the `x-should-retry` response header, so your client must inspect that header before it makes another attempt. The status code alone doesn't settle the question.

That means your error path needs access to response headers as well as the JSON body. While you're reading them, save `request-id` too, since that is the value to include if the 500 ends up escalated to support.